**Q: I asked about groceries in a normal Claude chat and it pulled my transactions with no permission prompt. Shouldn't it ask every time?**

Not by default. After you link accounts through Personal Finance (in beta on Pro, Max, and Ultra plans in the US), Claude reads them in chats without asking each time. You can change that through the setting for Plaid, the network that connects Claude to your banks; it's under "Connectors" in the "+" menu at the message box. Linking and unlinking are treated differently from reading: Claude asks you before it links or unlinks a bank from within a chat.